To show how a company's projections change under different assumptions, Claude is told to model three cases side by side: Bull, Base and Bear. One table records what each case assumes, a second records the results each case produces, and written rationale explains all three. Together these pieces make up the Scenarios tab, which is built in Step 8 of the Financial Modeling workflow (Task 2) of the initiating-coverage skill, part of the equity-research plugin in Anthropic's anthropics/financial-services repository on GitHub.